Swapping the tools or MCP servers of a Claude Managed Agents session partway through is possible, provided the session is not running and was created from an agent reference or a deployment reference. No other part of the agent configuration is updatable mid-session; `tools` and `mcp_servers` are the whole list. Both fields are nested inside the optional `agent` parameter of the beta Update Session endpoint, `POST /v1/sessions/{session_id}`.